Refused role attempts and short-lived objects in an Enterprise Frontier Safeguards (EFS) bucket can be normal verification activity. A small object written, read and removed under `safeguards-data/verify/` or `verify/` is a test object, and one written and removed under `transcripts/test-setup/` belongs to the transcripts check. Reads of the bucket configuration and role tries, some meant to be denied, have the same origin: the Claude Console's "Test setup" and the checks that run later.